The smoke test for a Claude Managed Agents session consists of one inexpensive probe turn sent before the real kickoff message. A typical probe reads: "Confirm you can reach <service> and list 1-2 items; don't start the task". The calling code verifies the reply, and only then sends the kickoff. Jobs that rely on MCP servers, credentials or locked-down hosts should run it. A job with no external dependencies can skip it.